An operator can tighten the network rules on a sandbox and still see an agent read a web page on a self-hosted Claude Managed Agents server. The explanation lies in where the request is made: searches and page fetches are performed by the inference provider, outside the sandboxes, so sandbox rules never apply to them. The tools that behave this way are `web_search` and `web_fetch`.